**Quick check: Kenta Yamamoto tried Claude Code sub-agents for a month and concluded that the data mattered more than the agent?**

That's right in substance. Kenta Yamamoto of primeNumber went all in on Claude Code sub-agents for 30 days. By his account, as given in the description of his Code with Claude session "Code less, query more with sub-agents and data", what he found was that "the real unlock wasn't the agent, it was the data layer feeding it." The data layer here means the data supplied to the agent. This is his own conclusion from his 30-day effort.